# Calculated, assumed or left out: comparing the parts of a quarterly estimate

Items in the quarterly estimate example of tax-season-organizer, a skill in Anthropic's Small Business plugin, fall into three groups. The example concerns a made-up sole proprietor in 2025, and its summary lists assumptions under a heading that asks the user to review them with an accountant.

| Item | Treatment in the example | Caveat attached |
|---|---|---|
| Self-employment tax | Calculated as annualized net profit × 92.35% × 15.3% | The full 15.3% applies because the Social Security cap of USD 176,100 is not hit |
| Federal bracket | Assumed at 22% | Confirm with an accountant; household income affects it and the effective rate may differ |
| Business structure | Assumed to be sole proprietor | Confirm with an accountant |
| Annual profit | Assumed to be Q1 × 4 | Income may be seasonal |
| State taxes | Not included | Listed among the assumptions |
| QBI deduction (up to 20%) | Not applied | Could reduce federal tax significantly |
| Retirement contributions, home office, vehicle | Not applied | Listed among the assumptions |

Self-employment tax follows a stated formula. Multiplying annualized net profit by 92.35% produces what the example calls the SE base, and 15.3% of that base is the tax. Federal income tax rests on a bracket that the example marks as estimated, so the federal figure changes if an accountant arrives at a different rate.

Among the omissions, the QBI (qualified business income) deduction is the one for which the example describes an effect. The deduction is left out of the calculation, and the assumptions list tells the reader that it could lower federal tax by a significant amount.